**Is there a flag to turn on streaming refusals, and where are they supported?**

We deploy on Google Cloud today and may try Managed Agents later.

**Answer:** There is nothing to enable. Streaming refusals, in which a safety classifier stops a Claude response as it streams, are always on. Status depends on the API:

- **Messages API:** available for all models on the Claude API, Claude Platform on AWS, Amazon Bedrock, Amazon Bedrock (bedrock-runtime), Claude Models on Google Cloud (both Anthropic managed and Google managed) and Microsoft Foundry.
- **Managed Agents:** in beta for all models, on the Claude API and Claude Platform on AWS.

Your Messages API streams on Google Cloud can therefore already end with `stop_reason` `"refusal"`, and your handler should check for it.